**Session budget: what it covers and when it can be set**

A session budget is the spending cap of a Claude Managed Agents session (beta), and workflow runs, the background jobs of dynamic workflows, count toward it. It has to be set when the session is created, as an existing session can't be given one. The amount is in cents, so "500" is $5. Once the session reaches the budget, runs pause. Raising or removing it resumes the runs it paused, unless an interrupt paused them too. Runs rely on the `multiagent_20261001` type, which Amazon Bedrock doesn't have.